**Who else can open this folder?**

A sales manager, Dmitri, asks Claude to drop a draft price list into a Google Drive folder. He shared that folder months ago and no longer remembers with whom. His habit has been to open the sharing dialog by hand first.

Claude Desktop on 3P 20.24353.0 or later can look for him, provided `managedMcpServers`, the key that lists the connectors an administrator deploys, has a Google Drive or Gmail server. Before Claude writes to a Drive file or folder, it can check whether people outside the organization can read it. Before it sends an email, it can check whether such people would get it.

For the check, Claude Desktop reads the item's sharing list in Google Drive and can list up to ten of Dmitri's own files, without asking him. It uses only Google Drive tools that Claude can also use without asking.